The token audience app registration represents the Claude API inside a Microsoft Entra tenant for Workload Identity Federation. Entra ID issues a token only if the requested audience exists in the tenant as an app registration with a service principal. One registration is enough, since every workload in the tenant can request tokens for it. When it is missing, requests fail with a "resource not found in tenant" error, coded `AADSTS50001` by the managed identity endpoints and `AADSTS500011` by the Entra token endpoint.